A wedding photographer has a couple ready to book and a standard contract template. He wants the contract out for signing, but he worries about it reaching the couple before he has said yes.

The send-for-signature skill, part of the Paperform plugin for Claude, addresses both points. It prepares a Papersign document from a template, and it sends that document for e-signature only after explicit confirmation. Preparing and sending are separate stages, with his clear approval required between them.

The plugin's listing gives "send this for signature" and "get this contract signed" as phrases the skill is meant for. He can ask in either way. The skill prepares the Papersign document from the template, and the document goes out for e-signature once he has explicitly confirmed.